Halfway through a volunteer-rota project for a food bank, Daniel spots a worked sample in the Zoom plugin's rest-api skill and is tempted to copy web addresses for calendar calls straight out of it. He wonders whether a sample is the right place to take them from.

It is not. The Zoom plugin for Claude, in the anthropics/knowledge-work-plugins repository, gives its files separate jobs. The Calendar reference, `references/calendar.md`, is meant for endpoint discovery and inventory: finding which Zoom Calendar API operations exist and what their paths are. Its paths are generated from the official Zoom API Hub `paths` object. About the skill's `examples/` directory, the file says: "Use `../examples/` for orchestration patterns, not as the canonical source of path names."

Daniel reads the examples for patterns of orchestrating calls and takes each path name from `references/calendar.md`.